**Choosing a compaction trigger when a person is waiting**

Lena is designing an assistant that dispatchers consult all shift, in one conversation that will outlast the model's context window. Each dispatcher sits watching for every reply.

The Claude API offers compaction, which condenses earlier turns into a summary, with two triggers, both in beta. At a token threshold (`compact-2026-01-12`), the turn that crosses it waits while the summary is written. On demand (`compact-2026-09-04`, with `compaction={"type": "summarize"}`), a separate request returns the summary, and sending it in the background means no turn waits.

For Lena, whose conversations run long enough to compact and have someone waiting on every turn, background compaction is the recommended choice. It comes with one condition. Turns sent while the summary is being written carry the full history, so she must ask for it early enough that those turns still fit in the context window.